**Our company sells a product in the MCP space, and I'd love to demo it to the enterprise crowd. Could I grab a slot at an Enterprise IG session?**

Not for a demo meant as a pitch. Every discussion and session of the Model Context Protocol (MCP) Enterprise Interest Group is protocol-focused and vendor-neutral, and the group is not a venue for product pitches or vendor-specific marketing. Discussion of product-specific or vendor-specific solutions falls outside its scope. Participants contribute as practitioners, sharing their deployment experience and their requirements, and not as representatives promoting a commercial solution. If your work has shown you where MCP falls short in production, describe that gap in protocol-level terms and leave the product out.